**`tool_removal` is asymmetric with `tool_addition`**

`tool_removal` identifies its target by reference only, whereas `tool_addition` may hold either a reference or a full definition under the Claude Messages API's `inline-tools-2026-09-15` beta header. The withdrawal can be undone, since a removed tool may be defined again or re-offered later in the conversation. This system message withdraws `get_weather`:

```json
{
  "role": "system",
  "content": [
    {
      "type": "tool_removal",
      "tool": {"type": "tool_reference", "name": "get_weather"}
    }
  ]
}
```